**List User Activity: header and response shape**

List User Activity (`GET /v1/organizations/analytics/users`) is an analytics endpoint for organizations on a Claude Enterprise plan, called with an API key that has the `read:analytics` scope. It accepts an optional `anthropic-version` header. The response carries `data`, an array of `AnalyticsUserActivity` objects. Each object includes three product groups, `chat_metrics` (claude.ai), `claude_code_metrics` and `cowork_metrics`, along with the standalone counts `claude_apps_tagged_request_count`, `connector_file_download_count` and `connector_file_upload_count`.

```
GET /v1/organizations/analytics/users?date=2026-09-01
```